CodeRabbit was featured in the customer spotlight of Anthropic's September 23, 2026 announcement of the Claude Marketplace. Anthropic reported that CodeRabbit used the marketplace to put part of its Anthropic commitment toward Vercel, which is where CodeRabbit's coding agents run. The marketplace lets customers use a portion of their committed Anthropic spend on agents and products from other companies.